Joe Tustin, Principal Technologist, Applied AI at the cybersecurity company Cyera, argued in Anthropic's Claude Enterprise case study that "Saying no AI is not a strategy." His reasoning was that a company ends up with people who use AI on their own, completely outside the company's network. For organizations concerned about shadow AI, meaning AI tools that employees adopt without their security team's oversight, his advice was to give them "a sandbox environment to test in."